Deal counsel using Anthropic's corporate-legal plugin, from the claude-for-legal repository, may want to revise how often the deal team is briefed, how much trust AI bulk review (Luminance / Kira) receives, which data room platforms count as trusted, or where the materiality thresholds for contract value, headcount and revenue sit. All four settings belong to the M&A module part of the practice profile, and the skill for changing them is `/corporate-legal:customize`.